**Q: We rely on "Suspend session deletion" in our third-party Claude Desktop deployment to keep old sessions. What happens when it's retired, and how do we avoid losing them?**

**A:** Claude Desktop v4.16336.0 (2026-11-03) deprecated that third-party (3P) setting, `sessionRetentionHold`, and scheduled it to be ignored from 12:00 PM PT on December 17, 2026. From then, retention periods permanently delete the idle sessions that it had kept. To keep them, follow this order:

1. Set all three retention periods to 3650 days where they are set, and in each per-group policy that sets one of them.
2. Once devices have the new periods, remove the `sessionRetentionHold` key.